Each morning, one developer at a job-board company exports the output of the overnight listing-cleanup run and emails it to a colleague who loads it into the search index. They assume that fetching the output directly would take more than read-only access.

It doesn't. In Claude Models on Google Cloud (Anthropic managed), the Google Cloud IAM permission `messageBatches.get` authorizes two message batches routes:

```
GET /v1/messages/batches/{message_batch_id}
GET /v1/messages/batches/{message_batch_id}/results
```

The first reads a batch's metadata and the second downloads its results. A companion permission, `messageBatches.list`, authorizes `GET /v1/messages/batches`. All three predefined roles hold both: `roles/claude.admin`, `roles/claude.user` and `roles/claude.viewer`.

An index-loading script with `roles/claude.viewer`, granted on the Google Cloud project, can list the batches and download the results itself, which ends the email step. It also means that anyone given the Viewer role can read batch results.